**YouTrack plugin for Claude: issue lookup tools**

The YouTrack plugin in the Claude marketplace connects Claude to YouTrack, and five of its listed tools are for finding and reading issues:

- `search_issues`
- `get_issue`
- `get_issue_comments`
- `get_issue_fields_schema`
- `get_saved_issue_searches`

One of the five is a search tool. The other four begin with `get_` and are named for an issue, its comments, the schema of issue fields and saved issue searches. Finding and summarizing issues is among the uses the plugin's listing describes.